**We run Claude Code's self-hosted runner. Does it support Claude Tag yet, and can sandboxed commands be given something other than the real session token?**

Both arrived in Claude Code 2.1.353, each with a platform limit.

Claude Tag configurations are supported on self-hosted environments through this command, which is in public beta and for Linux:

```bash
claude self-hosted-agent-proxy
```

For the token, the self-hosted runner gained the `--hide-token-from-sandbox` flag. With it, commands that run in the Bash sandbox receive a stand-in for the session token. The flag is not available on Windows.